A BAA, short for Business Associate Agreement, narrows the platforms on which a company can use Enterprise Frontier Safeguards (EFS) for Claude. EFS is in beta. For a company that has a BAA with Anthropic, two platforms currently don't offer it: Claude Models on Google Cloud (Google managed) and Amazon Bedrock.